**Two different project numbers in `data_controls.update`**

`client.beta.organization.providers.google.projects.data_controls.update` (Python SDK) involves two project numbers when saving Enterprise Frontier Safeguards (EFS, beta) storage on Google Cloud. The first argument is the number of the project that calls Claude. The `project_number` inside each bucket entry belongs to the bucket's project and, like `bucket_name`, comes from Terraform's output.

```python
client = anthropic.Anthropic()

controls = client.beta.organization.providers.google.projects.data_controls.update(
    "123456789012",
    cmek={
        "type": "enabled",
        "external_key_ids": {"us": "ekey_011CZkZFr7KpXc4nMgSvQh3w"},
    },
    storage={
        "type": "enabled",
        "buckets": {
            "us": {
                "project_number": "BUCKET_PROJECT_NUMBER",
                "bucket_name": "YOUR_BUCKET_US",
            },
        },
    },
)
```

Omit `cmek`, the customer-managed encryption key settings, altogether if you have no key of your own.